Two teammates disagree about how to rein in a greenhouse control agent that reads sensors and adjusts vents using Claude with thinking and tools on the Claude API. One wants a ceiling on every call to the model. The other wants Claude to have something to aim at for the complete adjustment cycle.

They are describing two separate controls with different scopes:

| Control | Scope | Nature |
| --- | --- | --- |
| `max_tokens` | One request | A limit |
| Task budget | The full assistant turn | A target given to Claude |

An assistant turn covers the whole tool loop. It continues through each user message that holds tool results and ends when Claude gives its full response. A cycle with five sensor reads therefore spans several requests, and `max_tokens` applies afresh to each. The first teammate needs `max_tokens`, and the second needs a task budget.